**Which macOS permissions does quick entry in Claude Desktop need, and what is each one for?**

Quick entry, the Claude Desktop feature that opens Claude from any app on your Mac, relies on three:

- **Screen recording** is required to capture screenshots and share application windows.
- **Accessibility** is required for quick entry functionality.
- **Speech recognition** is required for voice dictation, which is available on macOS 14 or later only.

All three can be reviewed or changed in macOS under System Settings > Privacy & Security. If screenshots or window sharing won't work, look at Screen recording there; for dictation, check Speech recognition.